# One credential per client in the Anthropic C#, Go and Java SDKs

The Claude API accepts two familiar kinds of credential: an API key and an authentication token. Older SDK majors (C# v12, Go v1, Java v2) sent both, each in its own header, when a client had both. The majors built for API version `2026-10-21` (C# v13, Go v2, Java v3) put the key and the token in a shared header, so a client holds just one credential.

Each language names its credential settings differently and rejects a second credential at a different moment.

| SDK | Credential settings | Result of supplying two |
|---|---|---|
| C# v13 | `ApiKey`, `AuthToken`, `ClientOptions.Credentials` | Setting the second throws `ArgumentException` |
| Go v2 | `option.WithAPIKey`, `option.WithAuthToken`, `option.WithConfig`, `option.WithProfile`, `option.WithFederationTokenProvider` | Every request from the client fails |
| Java v3 | `apiKey`, `authToken`, `configurationProvider` | `build()` throws `IllegalStateException`, naming the settings |

Go reports the problem latest. `anthropic.NewClient` has no error return, so the program gets a client back and only meets the error when it sends a request. In Java the rule covers three builders: `AnthropicOkHttpClient`, `AnthropicOkHttpClientAsync` and `AnthropicBackend`.

Absent values are not counted. C# disregards `null`, and Java disregards both `null` and an empty `Optional`.

These constructions are valid, because each supplies a single credential:

```csharp
AnthropicClient client = new() { AuthToken = token };
```

```go
client := anthropic.NewClient(option.WithAPIKey(apiKey))
```

```java
AnthropicClient client = AnthropicOkHttpClient.builder()
    .apiKey(apiKey)
    .build();
```